**Q: A colleague says the dosing part of the anthropics/healthcare FDA Clinical Protocol Template can apply to devices too, even though there's no "dose." Is she right?**

She is. Section 6.1.2, Dosing and Administration, of the template in Anthropic's clinical-trial-protocol skill acknowledges that much of its guidance is specific to drugs, but says similar considerations apply to certain devices. It gives two examples. Some devices have adjustable settings, including settings related to energy delivery to participants. Other devices must be sized correctly for individual participants. As with drug dosage, these considerations should be described for devices, as applicable, so a trial of a device with adjustable energy delivery would cover those settings in 6.1.2.